Next quarter's planning meeting is a week away, and Hana, head of growth at a language-learning app, wants to explore hypothetical scenarios. She also wants some way to judge how accurate a forecast is before she relies on it.

The Funnel plugin for Claude, which its marketplace listing describes as cross-channel marketing analytics across 600+ connectors, names three forecasting tools:

```
measurement_get_forecast_model_accuracy
measurement_list_forecast_channels
measurement_run_forecast_what_if
```

By name, `measurement_run_forecast_what_if` corresponds to her scenarios, and `measurement_get_forecast_model_accuracy` corresponds to her concern about accuracy. The third, `measurement_list_forecast_channels`, refers to listing forecast channels. All three carry the word "forecast" and the `measurement_` prefix. Funnel's listing states the names only, without parameters or details of how the forecasts are made.